**Q: Never set up anything on the developer side. Can I still claim my Max plan's API credits, and does it matter which organization I pick?**

You can, and the choice matters. The credits included with Claude Max, Ultra, and Team plans go to a Claude Console organization. If you don't have one, create it at platform.claude.com first, or create it during the claim flow.

Link the organization that you plan to build in. Each plan links to one Console organization, and each Console organization can receive credits from only one plan, so an organization already receiving credits from a colleague's plan can't take yours as well. You can't change the linked organization yourself afterward; that requires contacting support.